Refunds on one style of boot have piled up at a small footwear shop, and the owner wants to know why. His export shows dates, amounts and products, but the reason was never recorded. He suspects sizing and half hopes to have it confirmed.

The review-reputation skill in Anthropic's Small Business plugin sets a limit on what Claude may conclude from order data: "Report what the data shows and nothing beyond it." If refund reasons are not recorded, Claude is to say that they are unavailable and not infer why people asked for their money back.

Following that instruction, the report for the footwear shop would surface the cluster of refunds against the one boot, which the skill regards as a sign of a product problem. It would then state that the reasons are unavailable. It would not name sizing, quality or anything else as the cause.